Nested skills, meaning skills in a `.claude/skills/` directory below where you started Claude Code, don't load at startup. They are absent from the `/` menu and can't be invoked by name until Claude first reads or edits a file in that subdirectory. After that they remain available for the rest of the session. Running `/add-dir` with the subdirectory's path loads them sooner and requires Claude Code v2.1.257 or later. File-triggered loading doesn't occur while the sandbox is on, or until a restart after turning it off.